Three responses are open to a user asked for seed launch review docs, PRDs or tracker links while setting up Anthropic's `product-legal` plugin (claude-for-legal repository): pasting the contents, sharing a file path, or saying "skip for now." Skipping leaves a flagged gap in the configuration that can be filled later. Whether the question calls for an upload or a typed reply, Claude is directed to ask it and then actually wait, without lining up the next question. This pacing rule is set by the plugin's cold-start-interview skill.